`-p` makes Claude Code print a reply without opening the interactive interface, which suits scripts. The prompt can be an argument or come in on stdin, and the flag also works together with `--continue` and `--resume <session-id>`. On Windows, this command sends a file's contents as the prompt along with `--continue`:

```text
type notes.md | claude -p --continue
```